**I put a relative path to `socat` in my own `~/.claude/settings.json` for Claude Code's sandbox and nothing changed. What's wrong?**

Two things. First, `sandbox.socatPath` is a managed-only setting, so it belongs in the managed settings your organization deploys rather than your user file. Second, the value must be absolute. Claude Code discards a relative path and goes back to searching `PATH` for `socat`, just as it does when the key isn't set.

A working `managed-settings.json` looks like this:

```json
{
  "sandbox": {
    "enabled": true,
    "socatPath": "/opt/admin/socat"
  }
}
```

The key points the sandbox network proxy at a `socat` binary installed outside `PATH`. It applies only on Linux and WSL2.